A plugin installed in Claude, which bundles skills, commands, MCP connectors and agents as one unit, is recorded on your account for the organization you're in. Its components follow that account. In chat on the web, desktop and mobile, the plugin's skills, commands and connectors are available in your conversations, apart from a local connector, which doesn't work in chat. In Cowork, its skills, commands, agents and connectors load into your tasks the next time you start one.